**I blanked my key with `ANTHROPIC_API_KEY=""` so Workload Identity Federation would take over. Now the Anthropic SDK fails with an empty credential. Isn't blank the same as not set?**

They aren't equivalent. A credential environment variable that is exported with an empty string still exists, and empty values can win their slot in the SDK's credential precedence order. Authentication then fails with an empty credential.

Take the variable out of the environment entirely:

```bash
unset ANTHROPIC_API_KEY
```

The same advice covers any credential environment variable, such as `ANTHROPIC_AUTH_TOKEN`: use `unset VAR`, not `VAR=""`. Look for empty assignments wherever your workload's environment gets defined.